**Q: What output formats does Claude for Manufacturing use? Is everything HTML?**

Its artifact style guide names three kinds of output, and only one of them is an artifact, meaning an HTML page. A report, dashboard or ranked analysis becomes an HTML artifact in the plugin's house style, since it is read at a glance and referred back to. A dataset becomes an XLSX workbook with one tab per entity, because it is meant to be filtered, pivoted and checked. A controlled document, such as an 8D, a quote or a supplier RFQ package, goes into the plant's own template rather than either of those forms.